Relevance to daily work is the test for whether an Agent Skill belongs in a user's active set. By that test, engineers get code review, deployment workflows and incident response. Salespeople get CRM operations, pipeline reporting and proposal generation. Finance staff get report generation, data validation and audit preparation. Each group contains only its role's Skills, so active sets stay focused. Enterprises on Claude Platform call these groups role-based bundles.